`user.define_outcome` is a client-sent event in Claude Managed Agents that starts a rubric-graded iterate loop in a session, meaning a loop of iteration in which the work is graded against a rubric. It is one of six event types accepted by `POST /v1/sessions/{id}/events`. It differs from `user.message`, whose role is to send a user message to the session.